**Q: Which models drop earlier thinking turns by default? Asking because of advisor caching.**

With thinking on and no explicit `clear_thinking` configuration, these default to `keep: {type: "thinking_turns", value: 1}`: Opus models before Claude Opus 4.5, Sonnet models before Claude Sonnet 4.6, and Haiku models through Claude Haiku 4.5. That default shifts the advisor's quoted transcript each turn and causes misses in the advisor-side cache of the advisor tool (beta), raising cost without affecting advice quality.

All turns are kept by default on Claude Opus 4.5 and later Opus models, Claude Sonnet 4.6 and later Sonnet models, Claude Haiku 5.5, and Claude Fable and Claude Mythos models. Setting `keep: "all"` preserves advisor cache stability.